A logistics company calls Claude through Amazon Bedrock from a C# shipment tracking service. After installing the Bedrock package, the developer finds two similarly named client classes and cannot tell which one to create.

In the `Anthropic.Bedrock` NuGet package of the Anthropic C# SDK, the choice follows the Bedrock endpoint being called:

* For `bedrock-mantle`, use `AnthropicBedrockMantleClient`. It takes an optional `MantleAwsClientOptions` config object.
* For `bedrock-runtime`, use `AnthropicBedrockClient`, which is for the `InvokeModel` API. It accepts `AnthropicBedrockCredentialsHelper.FromEnv()` or explicit credentials.

If the tracking service uses the `InvokeModel` API on `bedrock-runtime`, the developer creates an `AnthropicBedrockClient` and supplies credentials in one of those two ways. If it targets `bedrock-mantle`, the developer creates an `AnthropicBedrockMantleClient`, passing `MantleAwsClientOptions` when configuration is needed.